**I've looked everywhere for the token rate card specific to Claude Managed Agents and can't find it. Where is it hiding?**

There isn't one. A Managed Agents session pays the regular rates of whichever Claude model it runs, so Claude Sonnet 5.6 costs $2 USD per million input tokens and $10 USD per million output tokens. Prompt caching multipliers carry over unchanged. Look up cache reads per model, because no single price covers them all: a million cache read tokens cost $0.10 USD on Claude Sonnet 5.6, $0.20 USD on Claude Opus 5.6, and $1 USD on Claude Fable 5.

A web search triggered during the session adds the standard $10 USD per 1,000 searches. On Amazon Bedrock, AWS does the billing and these Managed Agents rates don't apply.